A finance operations lead works at a company whose AI assistant comes from Microsoft. Her analysts have asked for S&P Global's company-profile and earnings-preview skills, and she needs to know where the content goes.

The S&P Global Plugin's README, in the `anthropics/financial-services` GitHub repository, covers Microsoft Copilot. It says to paste the skill content into a custom prompt or a system instruction, with the choice depending on the Copilot configuration, such as M365 Copilot or Copilot Studio. It adds that enterprise deployments via Copilot Studio allow uploading knowledge sources directly.

This works because the skills are plain markdown files, and the aim on any platform is to load the content so the model has it as persistent context. Access to S&P Global data through a subscription is still required.